Zapia, BrainLogic's AI assistant for Latin American consumers, had localization as a crucial requirement. Anthropic's case study says that other large language models could engage in general conversations but lacked Claude's nuanced understanding of Latin American cultures, dialects and commerce norms; it names no model versions in this comparison. Nicolás Loeff, CTO of BrainLogic, put it this way: "Claude understands the particularities of each region and speaks differently to a user in Uruguay versus Colombia."